**Sending the file beta from three different tools**

A newsroom's data desk talks to its self-hosted Claude Managed Agents server through shell scripts, a Python service, and the `ant` command-line tool. All three handle document files, and the developer wants to know where the required opt-in goes in each.

The self-hosted Files API preview needs the `self-hosted-files-2026-12-09` beta, and each client carries it differently:

* **cURL:** put the value in the `anthropic-beta` header.
* **SDK:** supply it on every call, not as a one-time client setting. Session calls attach the Managed Agents beta on their own.
* **`ant` CLI:** use `--beta self-hosted-files-2026-12-09`. Session commands need `--beta managed-agents-2026-04-01` as well.

In the Python SDK, the per-call form is the `betas` argument:

```python
betas = ["managed-agents-2026-04-01", "self-hosted-files-2026-12-09"]
client.beta.files.list(scope_id=session_id, betas=betas)
```

These requests should go only to the self-hosted server, as the hosted service refuses the files beta.